To see how connected ad platforms performed compared with the previous period, a user of the Adspirer Marketing Analytics plugin for Claude can get a scorecard across channels. It is read-only and lists spend, conversions, cost per acquisition (CPA) and return on ad spend (ROAS), along with a blended total and the period-over-period change. The command that generates it is:

```
/performance-review
```